Consider a role that has been allowed `aws-external-anthropic:CreateInference` and nothing from AWS STS. Its calls to Claude Platform on AWS are refused, and changing from SigV4 to an API key would not help, since either kind of caller needs the same two STS permissions: `sts:GetWebIdentityToken` and `sts:TagGetWebIdentityToken`. Lacking just one of them is enough for the failure. The response is a 403 `permission_error`, with the denied action named in its message.